The secrets vault of a music-school scheduling app holds an entry labeled "AWS Claude key," created back when the app used Amazon Bedrock. Now that lesson reminders are moving to Claude Platform on AWS, a developer plans to paste in the same value.

The two products name different keys. Claude Platform on AWS authenticates with a Claude Platform on AWS API key or with AWS IAM through SigV4, the AWS request-signing scheme. Amazon Bedrock, in both its `bedrock-mantle` and `bedrock-runtime` forms, authenticates with an Amazon Bedrock API key or with AWS IAM (SigV4).

That leaves two options for the reminder service: use a Claude Platform on AWS API key, or sign requests with SigV4. IAM signing is the method that all three offerings share. The vault entry is better relabeled with the product it belongs to.